Every time Hana asks her coding agent for a small interface piece on her nonprofit's site, she worries it will pull in another package or reach for an old workaround. She maintains the site alone and would rather lean on what browsers already provide.

The Modern Web Guidance plugin, listed in the Claude marketplace, pushes in the direction she wants. It steers a coding agent toward native browser APIs, the capabilities built into the browser itself, and toward modern standards. It steers the agent away from legacy patterns and unnecessary dependencies. The plugin does this by placing current web platform expertise in the agent's context. Hana can phrase a request the way the plugin's own example does, "Add a popover menu using modern web APIs", and the skill retrieves the latest best-practice guide before any code is written.